**The JavaScript file is there, but nothing points to it**

Jonas builds internal tooling. He has a Claude Code plugin with a manifest and a `hooks/register.js` file full of event-handling code, but he hasn't told Claude Code where that code is.

He is one file short of a mod, a plugin whose entry file Claude Code calls when events happen (v2.1.287 or later). When Claude Code loads a plugin, it reads the plugin's `hooks/hooks.json`. The `modules` key in that file gives the path to the code, and having that key is what makes the plugin a mod. Jonas saves a `hooks/hooks.json` like this one:

```json
{
  "description": "The first-mod hooks module",
  "modules": ["./register.js"]
}
```

He lists one path, written relative to `hooks.json`. Since `register.js` sits in the same `hooks` directory, the path is `./register.js`.